# Decision guide: which MCP server to bundle in a Claude plugin

A Claude plugin can include an MCP (Model Context Protocol) server, and the kind you choose decides where it works: claude.ai chat (web, desktop, and mobile), Cowork in the desktop app, or Claude Code.

**To reach all three surfaces, choose a remote server.** This is an `http` or `sse` server with a fixed URL. Claude Code loads it. Cowork loads it too, and the user connects it under **Connectors** on the plugin's page. Chat lists it in that same **Connectors** area, where it works after the user adds or connects it.

**If Claude Code and Cowork are enough, a local server can work.** A local server is a command that the app starts, and `.mcpb` bundles count as local. Claude Code loads it. Cowork loads it when the session runs on the user's computer. Chat ignores it. On the web, the plugin's page labels the server **Runs in each session** or sets it apart from the plugin's other connectors.

**If users must supply values, plan around Claude Code.** A server that references `${user_config.*}` values loads there, and Claude Code prompts for the values. Cowork doesn't prompt, and it ignores the server when a referenced option has no default. Chat ignores the server when the reference appears in its URL.

**Check the result before publishing.** When you submit the plugin to the directory, the portal shows which surfaces it supports before you complete the submission. A mod, meaning code that the plugin names under `modules` in `hooks/hooks.json`, is listed in the directory for Claude Code.